# Code review: a cleanup job for vaults, environments and agents

The job under review retires old resources on Claude Models on Google Cloud (Anthropic managed). Its author annotated each route with the Google Cloud IAM permission it was expected to need:

```
DELETE /v1/environments/{environment_id}                   # environments.delete
DELETE /v1/vaults/{vault_id}/credentials/{credential_id}   # vaults.delete
DELETE /v1/vaults/{vault_id}                               # vaults.delete
# TODO: delete the agent
```

**Line 1 is correct.** `environments.delete` belongs to the Admin and User roles (`roles/claude.admin`, `roles/claude.user`), as do `environments.create`, `environments.update`, `environments.archive` and `environments.processWork`. The Viewer role, `roles/claude.viewer`, gets only `environments.get` and `environments.list`.

**Line 2 has the wrong comment.** Deleting a credential is authorized by `vaults.update`, the same permission used for creating or changing one. If the job should archive the credential instead, the permission is `vaults.archive`; a preliminary read uses `vaults.get`.

**Line 3 is correct.** Removing a whole vault is what `vaults.delete` covers. Admin and User hold it together with `vaults.create` (`POST /v1/vaults`), `vaults.update`, `vaults.archive` and `vaults.verify`, while Viewer shares only `vaults.get` and `vaults.list`.

**The TODO cannot be implemented.** Agents support archiving only, and no agent delete permission exists. Replace it with `POST /v1/agents/{agent_id}/archive`. Environments, vaults and sessions offer both archiving and deletion, so the job can choose either action for those.

**Role for the job:** every call here requires User or Admin.